The slack-gif-creator skill, part of Anthropic's anthropics/skills repository on GitHub, is a toolkit for making animated GIFs optimized for Slack. Its instructions describe eight animation concepts: shake/vibrate, pulse/heartbeat, bounce, spin/rotate, fade in/out, slide, zoom, and explode/particle burst. Each comes with a short description of how to produce the motion. The skill also encourages mixing the concepts in one GIF, and it gives bouncing with rotating and pulsing with sliding as sample pairings.